# Frequently asked questions: the agent object in Claude Managed Agents

**Can a session start with only a model name and a prompt?**
No. In Claude Managed Agents, an agent is a stored configuration and a session is one run that references it. The session needs the ID of an agent that already exists, so creating the agent always comes first. `model`, `system`, `tools`, `mcp_servers` and `skills` are top-level fields on `POST /v1/agents`.

**How often should my code call `agents.create()`?**
Once, during setup. Save the returned `agent_id` somewhere durable, such as a config file, an environment variable or a secrets manager. Each run loads that ID and calls `sessions.create()`. Code that creates an agent at the top of its hot path piles up orphaned agents and pays the create latency every time.

**The system prompt needs a fix. Do I make a second agent?**
Send `POST /v1/agents/{id}` to the existing one. An update that changes the agent produces a new version. For reproducible runs, pin the session with `{type: "agent", id, version}`; a plain string ID uses the latest version. One exception applies to agents managed as files with `ant apply`: edit the file and re-run the command, because an update made outside the files makes the next `ant apply` refuse to run.

**We already have dozens of duplicate agents. Can a script archive them?**
Be careful. Archiving is permanent on every Managed Agents resource, and no unarchive operation exists. An archived agent, environment, session, vault or credential becomes read-only, and an archived memory store blocks writes. A script that calls `.archive()` on the production agent by mistake cannot be undone, so archive or delete only on an explicit request from the user.